To confirm that a command added by a Claude Code mod replies with the right words, a test compares the result's `text` field to the expected string using `expect(...).toBe(...)`. For a `/tally` command that has counted two tool calls, the check looks like this:

```typescript
const answer = await $.command.run({ command: 'tally', args: '' })
expect(answer.text).toBe('Claude has made 2 tool calls since this mod loaded')
```

The method that runs the command inside the test and produces `answer` is `$.command.run`.